# Worked example: briefing a client team on where MCP tool annotations may go

A developer who maintains a Model Context Protocol (MCP) client is asked by her team which annotation ideas are being discussed and where to follow them. She answers from the position of the MCP Tool Annotations Interest Group at its 2026-04-20 charter, one question at a time.

**"Could annotations change from one call to the next?"** She explains that these are called runtime annotations, and that the group is exploring whether they merit a place in the protocol. The same holds for tool response annotations and for structural changes to the annotation system. All three are subjects of exploration.

**"Is anyone proposing model preferences or a broader set?"** She points to two SEPs, the proposals used to change the MCP specification. SEP-2417 is "Model Preferences for Tools" and SEP-1984 is "Comprehensive Tool Annotations". Each was a Draft on 2026-04-20, and each is on the group's initial discussion agenda.

**"Our client filters skills as well as tools. Is that connected?"** It may be. Skill-level metadata may interact with tool annotations for discovery and filtering, which is why the Skills Over MCP WG counts as a related group. She adds that the other related group is the Security IG, whose interests overlap on trust and sensitivity annotations (SEP-1913).

**"Whom do we follow?"** She names the two initial facilitators, Robert Reichel of OpenAI and Sam Morrow of GitHub, and tells the team that the group's Discord channel is #tool-annotations-ig.